# Comparing the Five Key Transcription Events in the Zoom Video SDK for Web

An app built on the Zoom Video SDK for Web learns about live transcription by subscribing to events on its client. The live transcription guide in the Zoom plugin, kept in Anthropic's knowledge-work-plugins repository, picks out five key events. They differ in when they fire and in how much data, called the payload, they hand to the listener.

| Event | Fires when | Payload |
|---|---|---|
| `caption-message` | Transcription text is received | Text, speaker, done flag |
| `caption-status` | Status changes | Language, enabled state |
| `caption-enable` | Captions are enabled or disabled | Boolean |
| `caption-language-lock` | The host locks the language | Boolean |
| `caption-host-disable` | The host disables captions | Boolean |

The first two events deliver several fields. `caption-message` concerns the words themselves, reporting what was transcribed and who said it. `caption-status` describes the captioning setup instead, covering the language and whether captioning is enabled.

Each of the remaining three passes a single Boolean. One of them, `caption-enable`, reports captions switching on or off, and the other two report actions taken by the host: locking the language and disabling captions.

The difference shows in how the listeners are written. A status listener receives an object, while an enable listener can branch on its argument directly:

```javascript
client.on('caption-status', (payload) => {
  console.log('Caption status:', payload);
});

client.on('caption-enable', (isEnabled) => {
  if (isEnabled) {
    showCaptionUI();
  } else {
    hideCaptionUI();
  }
});
```